A platform engineer at a logistics company is deciding how much automation to build around his MCP tunnels. He normally assumes that an API will give notice before anything breaks, and he plans to write his scripts once and leave them alone.

That assumption does not hold for the Claude API's Tunnels API. It is in research preview, and it may change without a deprecation period. His scripts should be easy to revisit and update.

The preview status comes with a second condition. Requests to the Tunnels API, such as `POST /v1/tunnels/{tunnel_id}/certificates/{certificate_id}/archive`, require this beta header:

```
anthropic-beta: mcp-tunnels-2026-06-22
```

Keeping that value in one shared setting gives him a single place to edit, instead of a copy in every script.